Reading his proxy's log, network engineer Ravi can't explain a pattern: one request stays open for about twelve and a half minutes, and a string of `504` errors follows. Developers only report that long turns fail.

The sequence comes from Claude Code behind a Claude apps gateway whose upstream is something other than `provider: anthropic`. The long request is a stream that delivered its first response event, `message_start`, and then carried only keepalive pings while Claude was thinking. With default settings, Claude Code ends such a stream after about 12.5 minutes. It then re-sends the request without streaming and retries, and a slow reply to one of those requests hits the proxy's timeout, which produces the `504` errors. Raising `CLAUDE_STREAM_IDLE_TIMEOUT_MS` in a gateway policy keeps the stream open longer.